A real test log may include text that the developer didn't write and doesn't control. The stand-in `run_tests` tool in Anthropic's async tool loop tutorial for the Claude Messages API returns a fixed summary, so this concern arrives with production tools. For outside text of this kind, the guidance to follow is "Treat tool output as untrusted." Some tools also perform actions with real risk, for example deploying or making a payment. An application with a tool like that should follow the guidance titled "Handle async tool output safely."